**Quickest way to get the `ant` CLI for the Claude API onto a Mac? And my Linux box?**

One curl command covers both machines. It works on macOS, Linux and Windows Subsystem for Linux (WSL):

```bash
curl -fsSL https://platform.claude.com/install/ant.sh | sh
```

On the Mac you have a second choice, Homebrew, which installs `ant` from the `anthropics/tap` tap:

```bash
brew install anthropics/tap/ant
```

The Homebrew command is the macOS option, so use the curl script on Linux or in WSL. Either method gives you `ant`, the command-line tool that can sign you in to the Claude API and send requests from your terminal.